**Moving an in-progress MCP tool call off an overloaded server**

Failing a half-finished tool call would force the client to start over from scratch on another server instance. An overloaded MCP server can avoid that by returning an incomplete response that asks for no input (it has no `inputRequests` field) and carries the work done so far in `requestState`. When the client resends the request with that field, whichever instance the load balancer selects continues from where the first one stopped. Model Context Protocol proposal SEP-2322 (Multi Round-Trip Requests, created 2026-02-03, status Final) calls this use case load shedding.